**`ANTHROPIC_IDENTITY_TOKEN_FILE` is read at every exchange**

`ANTHROPIC_IDENTITY_TOKEN_FILE` names the file from which the Anthropic SDK loads a Kubernetes pod's projected service account token under Workload Identity Federation (WIF). The SDK goes back to disk each time it exchanges that token for an Anthropic access token, and it refreshes the access token automatically. This behavior applies once the pod also sets `ANTHROPIC_FEDERATION_RULE_ID`, `ANTHROPIC_ORGANIZATION_ID`, `ANTHROPIC_SERVICE_ACCOUNT_ID` and `ANTHROPIC_WORKSPACE_ID`. It fits how Kubernetes treats the file, since the `serviceAccountToken` projection rotates the JWT before `expirationSeconds` elapses.